Dispatchers at a courier company like their Claude API route assistant, except that a handful of requests take far longer than the rest. The developer's instinct is a hard cutoff on everything.

Finding out why the slow tasks are slow comes first, because each cause has its own lever. Where the work itself runs long, limits and signals apply. Where similar tasks vary in time, hedged requests apply: a second attempt for a task that reaches a deadline. Where tasks stall, the candidates are retry settings, rate-limit headroom, and moving compaction off the user's path.

The cutoff has a price, since a stop that fires costs an answer and the dispatcher gets no route. Hedging has one too: it adds a second attempt's cost for each task that reaches the deadline. Counting on recorded runs shows how often a proposed limit would fire.